Deleting a reply in a Claude Tag thread, a Slack thread where Claude has a working session, sends Claude no notification. Claude keeps the version of the reply that it already read. The deletion in Slack also doesn't remove the reply from the session's transcript. Deleting the thread's first message behaves differently, since that closes the session.